Connector migration takes three ordered actions when a Claude Enterprise MCP tunnel marked "This is a beta tunnel" is replaced, because the new tunnel's domain gives every connector a new URL. First, an Owner adds each new connector that wasn't added during setup, while the old ones stay in place. Second, members are asked to connect again. Third, once they have connected, an Owner goes to **Organization settings > Connectors** and removes each custom connector that points at the old domain.